A freelance designer is putting together a site for a yoga school. He needs pages that adapt to different screens, a testimonial block he can use again in several places, and one organized home for the school's colors and typefaces.

The Webflow plugin for Claude lists all three jobs under "Design and build" on its Claude marketplace page. It can create responsive pages. It can build reusable components, which suits the repeated testimonial block. It can also manage variables, which in Webflow hold a site's colors, fonts and spacing. The designer describes each of these in plain language, and the agent makes the change in his actual Webflow site, working from the design system already in place. He then opens the result in Webflow's visual editor to review and adjust it before publishing.